/balance-sheet is a command in the Arfiti plugin for Claude that presents the server's balance sheet from the Arfiti finance system. Along with the statement it shows the reconciliation verdict, an earnings bridge, an optional comparison and labelled liquidity ratios. The plugin's Claude marketplace listing notes that the command uses format_balance_sheet.py.